**Dual-era MCP servers and concurrent eras**

A dual-era server in the Model Context Protocol (MCP) implements both modern versions (revision `2026-07-28` and later, with version, identity and capabilities in per-request `_meta`) and legacy versions (`2025-11-25` and earlier, with an `initialize` handshake). Under revision `2026-07-28`, such a server MAY serve both eras concurrently on the same endpoint or process. The keyword is MAY, so concurrent service is permitted but not required.